A museum's exhibit research assistant has a debugging panel that pairs every tool call with its outcome. Now and then the panel shows a call to the collections database, which is reached through the MCP connector, with nothing beside it. The developer assumes that output was lost.

Nothing was lost, because the call hasn't run yet. On the Claude Messages API, a response can include an `mcp_tool_use` or `server_tool_use` block that has no result. To detect this, take the block's `id` and look for a later block in the same response with that value as `tool_use_id`. If there is none, the call is pending, and the API runs it when the application sends the next request.

The response's `stop_reason` decides what that request contains. The panel can label the call as pending, and an application that uses async tools should send only `tool_result` blocks in a `user` message while it is unfinished.